# Comparing status, audio data and transcription callbacks in the Zoom Video SDK for Linux

The Linux API reference in the partner-built Zoom plugin (`anthropics/knowledge-work-plugins`) lists several groups of media callbacks on `IZoomVideoSDKDelegate`, the SDK's C++ event interface. They differ in what they pass.

**Status callbacks pass helpers and users.** `onUserAudioStatusChanged` and `onUserActiveAudioChanged` each take an `IZoomVideoSDKAudioHelper*` and a user list. The video counterpart, `onUserVideoStatusChanged`, takes an `IZoomVideoSDKVideoHelper*` and a user list. `onUserShareStatusChanged` takes `IZoomVideoSDKShareHelper* pShareHelper`, `IZoomVideoSDKUser* pUser` and `IZoomVideoSDKShareAction* pShareAction`.

**Audio data callbacks pass `AudioRawData* data_`**, the SDK's handler for PCM audio. There are two parallel sets of three:

| Kind | Raw audio callback | Virtual speaker callback | Also passes `IZoomVideoSDKUser* pUser` |
|---|---|---|---|
| Mixed | `onMixedAudioRawDataReceived` | `onVirtualSpeakerMixedAudioReceived` | No |
| One-way | `onOneWayAudioRawDataReceived` | `onVirtualSpeakerOneWayAudioReceived` | Yes |
| Shared | `onSharedAudioRawDataReceived` | `onVirtualSpeakerSharedAudioReceived` | No |

In both sets, only the one-way callback comes with a user pointer.

**Live transcription callbacks pass status, text, message info or languages.** The interface has five of them. `onLiveTranscriptionStatus` carries a `ZoomVideoSDKLiveTranscriptionStatus`. `onLiveTranscriptionMsgReceived` carries the message text as `const zchar_t* ltMsg`, a user and a `ZoomVideoSDKLiveTranscriptionOperationType`. Both `onLiveTranscriptionMsgInfoReceived` and `onOriginalLanguageMsgReceived` carry an `ILiveTranscriptionMessageInfo*`. Finally, `onLiveTranscriptionMsgError` receives two `ILiveTranscriptionLanguage*` values, one for the spoken language and one for the transcript language.